Every hour, Shahboz Ibragimov's inbox is checked for customer emails awaiting an answer, and a draft response is prepared for him to review, edit and send. The thread decides whether that draft is written in Japanese or English, and its content draws on the knowledge base shared across the Nakama, his fleet on Claude Managed Agents. In his October 2026 article, Ibragimov, who works on Anthropic's Japan team, identifies the agent doing this as Henji, meaning "reply."